Diego trimmed his desktop MCP (Model Context Protocol) client's automatic registration request down to a few fields and left out any statement of what kind of app it is. Against an authorization server implementing OpenID Connect (OIDC), registration now fails on his redirect URI.

The missing field is `application_type`. In MCP protocol version `2026-07-28`, clients MUST specify an appropriate `application_type` during Dynamic Client Registration, the mechanism for obtaining an OAuth client ID without user interaction. Omitting it defaults to `"web"` under OIDC, and that default can conflict with native-style redirect URIs. A desktop application SHOULD use `"native"`:

```json
{
  "application_type": "native"
}
```

Diego can send the parameter to every server, since non-OIDC authorization servers safely ignore it. Dynamic Client Registration itself is deprecated as of `2026-07-28` and is kept for authorization servers that do not support Client ID Metadata Documents.